**New device requirements for a Claude Desktop on third-party (3P) data copy**

The new device in a copy must match the old one in platform (macOS, Windows, or Linux) and CPU architecture, and it must run the same Claude Desktop version or a newer one. Its OS user name and home-directory path must also be identical; otherwise Code sessions, scheduled tasks, plugins, and project folders stop working. Anything on the device that the configuration relies on for credentials has to be set up as before, such as a credential helper or other helper script, an AWS named profile, or a Google Cloud credentials file.